Omar is planning a dispatcher that routes each browser action to the right handler, and he has to estimate how many kinds of action it might receive.

The Claude Messages API groups these under `BrowserToolUseBlock`, a union of 31 tool use block types. A union here means that any single block is one of those member types. The definition names `BrowserNavigateToolUseBlock`, `BrowserListTabsToolUseBlock` and `BrowserNewTabToolUseBlock` first and then counts 28 more, which gives the total of 31.

The members include the tab-management blocks for `list_tabs`, `new_tab`, `switch_tab` and `close_tab`, and the reading blocks for `read_page`, `get_page_text`, `read_console` and `read_network`. Each of those eight blocks has `toolset_name: "browser"` and its own `name` value, such as `"read_console"`. A dispatcher covering the whole union needs to account for all 31 types.